Staying clear-headed in messy context is the reason a claude.com article about Cognition gave for one model's ability to keep working on its own for long stretches. As an example, the model worked with Cognition's internal debugging tools, reading through logs in the browser and reaching conclusions amid the noise. No earlier model had used those tools properly before Claude Fable 5.